A small fabrication shop has just started collecting its production exports, and the owner asks for the first morning report. He is curious how it can show what moved since last week when the shop has no last week on record.

It doesn't try. The `daily-production-report` skill in Anthropic's Claude for Manufacturing plugin normally lists week-over-week movers, drawn from history: either the day records written by the `morning-plant-pulse` skill or the exports. When there is no earlier day in the history or the exports, the skill tells Claude to skip week-over-week.

In the report's detail section, the movers are omitted entirely when there is no earlier day to compare. The owner's first report simply has no week-over-week movers, and the other detail tables remain part of the page.